When a business has nothing particular to say about a town it serves, listing that town on the main service-area page beats giving it a thin page of its own. A dedicated page is justified only by true, place-specific content, for instance a job done locally, which buildings are served, how quickly a crew gets there from the shop, or a permit or code unique to that town. This test is set by content_rewrite.md in the seo-ai-visibility skill of Anthropic's small-business plugin.